**Handling varied edge cases or several valid answers in a Claude prompt**

Suppose a task for Claude has various edge cases, such as sarcastic tweets mixed in with sincere ones, or suppose more than one type of response counts as valid and each type should be shown. Both needs call for several examples in the prompt, each a sample input matched to its desired output. That technique is multi-shot prompting, and in these cases it is chosen over one-shot prompting, where the prompt holds only one example.